**Q: Setting up the claude-for-legal law-student plugin, I was asked whether I'm "drill-me" or "explain-to-me." What's the difference, and am I stuck with my pick?**

That question is Part 2 of `/law-student:cold-start-interview`, "How you learn," which takes about two minutes and which the skill calls the key question. Under drill-me, the skill has Claude ask, hear your answer and push back without handing over the answer, so that you find it yourself. The skill describes it as "Socratic, but I'm on your side." Under explain-to-me, Claude explains the material clearly first and then asks questions to check your understanding, with less pressure and more scaffolding. Your choice sets the default, and you can override it in any individual session.